**Active** status is one of three conditions under which you usually request Anthropic's review of a connector, the review that precedes turning on the **Continue with Claude** dialog box (beta). The OAuth app's **Who can link** setting should also read **Any Claude user**, and no other review should be open, including an earlier connector request. If the app is in **Testing**, publish it for review first. If it's limited to your organization, open it to other people first.